A desktop support technician kept finding stray folders on staff laptops, left behind by tasks that appeared nowhere in Claude Desktop. She had been clearing them by hand.

In third-party deployments, Claude Desktop v6.28899.2 (2026-11-19) let the app do this cleanup. When both `chatSessionRetentionDays` and `coworkSessionRetentionDays` were set, the app could also delete folders left by chats and Cowork tasks it had no record of, for example if the app stopped in a task's first seconds. The two keys are the retention periods for chats and for Cowork tasks, and the cleanup depended on both being set.

A folder was deleted once it was unchanged for the longer of the two periods. With `chatSessionRetentionDays` at 30 and `coworkSessionRetentionDays` at 90, a leftover folder went after 90 unchanged days.